`@JsonProperty` includes a non-`public` field or getter method in the JSON schema generated for a tool's parameters by the Anthropic Java SDK. It should not be confused with `@JsonPropertyDescription`, whose job is to add a detailed description to a tool parameter. Both belong in tool classes, which are registered with `addTool` on the beta `MessageCreateParams` builder.

```java
static class GetWeather {

    @JsonProperty
    @JsonPropertyDescription("The city and state, e.g. San Francisco, CA")
    private String location;
}
```